**Q: My Claude Agent SDK conversation is long and well cached. If I switch from `claude-sonnet-5` to `claude-opus-5` partway through, the cache carries over, doesn't it?**

It doesn't. Each model has its own prompt cache, so what was cached while `claude-sonnet-5` was answering isn't available to `claude-opus-5`. After a mid-session switch with `setModel()` (TypeScript) or `set_model()` (Python), the next request recomputes the full conversation uncached, and it does so at the new model's rates.

The longer the conversation is at the moment you switch, the more that request has to recompute. Account for it when you decide where in a streaming-input session to change models.